**Cloud environment features with no self-hosted counterpart**

A cloud environment, the option in Claude Managed Agents (beta) where Anthropic runs the sandbox, offers four features that you give up with a self-hosted sandbox:

1. `file` and `github_repository` session resources
2. Repository skill discovery
3. Environment variable credentials in vaults
4. The preinstalled runtimes and packages

All four stop working after you switch to a `self_hosted` environment, even though the agent definition itself carries over.